**Q: I've run plenty of scanners, so I want specifics. Which vulnerability classes does the OWASP part of Claude Code Action's security review prompt name?**

The Security-Focused PR Reviews example in the Claude Code Action solutions guide asks for a comprehensive security review. Under the heading "OWASP Top 10 Analysis", its prompt lists ten items:

1. SQL Injection vulnerabilities
2. Cross-Site Scripting (XSS)
3. Broken Authentication
4. Sensitive Data Exposure
5. XML External Entities (XXE)
6. Broken Access Control
7. Security Misconfiguration
8. Cross-Site Request Forgery (CSRF)
9. Using Components with Known Vulnerabilities
10. Insufficient Logging & Monitoring

The guide counts this OWASP alignment among the workflow's key configuration points. A separate group, "Additional Security Checks", follows it in the same prompt.